**`sandbox` and `sandbox.enabled` in Claude Code**

`sandbox` is the Claude Code settings key that isolates Bash commands from the filesystem and the network on macOS, Linux and WSL2. Its sub-key `sandbox.enabled` turns Bash sandboxing on for those same platforms. Both keys can go in any settings file, meaning user settings (`~/.claude/settings.json`), project settings (`.claude/settings.json`), local settings (`.claude/settings.local.json`) or organization-deployed managed settings.